# Giving Claude a picture and accessibility details of an app element

A picture of an on-screen element, its accessibility label, and its accessibility value are among the details that Claude can get about part of an iOS app. They arrive when you send a message, for every element attached to it. In Claude Code Desktop, elements are attached from the iOS Simulator pane (a macOS public beta) by clicking **Select element**, picking the element, and clicking **Add to chat**, on Claude Desktop v18.58791.0 or newer.